To describe a device fully, a trial protocol should state its size(s) and model(s) and describe every component. Where they apply, it should also cover how the device is set and programmed, how long the implant or exposure lasts, and how often exposure occurs. This list comes from the Study Intervention Description (Section 6.1.1) of the FDA Clinical Protocol Template, which Anthropic's clinical-trial-protocol skill carries in the anthropics/healthcare repository.